Handling registration for a Zoom webinar involves several endpoints, and the Zoom plugin's granular scopes reference in the anthropics/knowledge-work-plugins repository assigns each its own OAuth scope, with `:admin` and `:master` variants given for every one shown here. The scope for updating questions uses the singular `registration_question`, while the listing scope uses the plural.

```
Perform batch registration      webinar:write:batch_registrants
Update registrant's status      webinar:update:registrant_status
Update registration questions   webinar:update:registration_question
List registration questions     webinar:read:list_registration_questions
```